# How to print Anthropic Go SDK spans to the console

OpenTelemetry records work as spans, which are timed operations grouped into a trace. The Anthropic Go SDK can produce spans for its Claude API calls, and a console exporter lets you see them. The setup uses four OpenTelemetry packages alongside the Anthropic SDK:

```go
"go.opentelemetry.io/otel"
"go.opentelemetry.io/otel/exporters/stdout/stdouttrace"
"go.opentelemetry.io/otel/propagation"
sdktrace "go.opentelemetry.io/otel/sdk/trace"
```

Build an exporter, wrap it in a tracer provider, register that provider globally, and register a propagator:

```go
exporter, err := stdouttrace.New(stdouttrace.WithPrettyPrint())
if err != nil {
    panic(err)
}
provider := sdktrace.NewTracerProvider(sdktrace.WithSyncer(exporter))
defer provider.Shutdown(ctx)
otel.SetTracerProvider(provider)
otel.SetTextMapPropagator(propagation.TraceContext{})

client := anthropic.NewClient()
```

Order matters for `otel.SetTracerProvider(provider)`. It has to run before the first call that you want traced. With the global provider registered, the client needs no tracing option, which is why `anthropic.NewClient()` takes no arguments here.

The `otel.SetTextMapPropagator` line is easy to skip and should stay. A propagator writes trace context into outgoing request headers, and OpenTelemetry for Go starts with none registered. If you omit the line, the Anthropic Go SDK sends its requests without a `traceparent` header. The spans recorded on the Claude API side then have no way to join your trace.